**Decision guide: which Zoom Contact Center material to believe**

Zoom Contact Center documentation, references and samples do not always agree. The contact-center skill of the Zoom plugin for Claude, a partner-built plugin in anthropics/knowledge-work-plugins, addresses this in its samples validation summary. It advises treating samples as "architecture guidance, not immutable source of truth" and ranks the available material for settling a conflict:

1. Current official docs.
2. Current platform API reference.
3. Latest shipped SDK headers/binaries.
4. Samples.

The summary also lists drift signals, which are places where some material has diverged from what is current. Three of them call for the following decisions.

**If a document shows the service initialized with a plain string.** Some docs give this simplified signature:

```
service.init("EntryId")
```

Current references emphasize item-based initialization instead, in which the service is initialized with an item. A developer who finds both forms settles the matter with the ranking above.

**If iOS example code uses an error callback.** A deprecated iOS error callback still appears in older samples and docs, according to the summary. Its presence in a sample therefore does not show that it is current, and samples hold the last place in the ranking.

**If a scraped reference page shows `TODO` or an error page.** Scraped reference pages include parser artifacts, meaning leftovers of the scraping process and not content of the API. The summary names `TODO` and error pages as such artifacts and says that scraped reference pages should not be treated as canonical API surfaces.